The 14:00–14:30 slot on the Founder stage at Code with Claude belongs to a talk delivered in Japanese by a speaker from primeNumber Inc. That speaker is Kenta Yamamoto, and the title of his session is "Code less, query more with sub-agents and data". It is one of the Japanese-language sessions on the day's schedule.